The S3 service may write inventory reports into a customer-held Enterprise Frontier Safeguards (EFS) bucket only when the request comes on behalf of that same account and bucket and carries a specific ACL. The Terraform bucket policy puts this condition on `s3.amazonaws.com`:

```hcl
Condition = {
  StringEquals = {
    "aws:SourceAccount" = local.account_id
    "s3:x-amz-acl"      = "bucket-owner-full-control"
  }
  ArnLike = { "aws:SourceArn" = local.bucket_arn }
}
```

The reports are daily Parquet listings of all versions, sent to `inventory` by `anthropic-slab` and `anthropic-media` and to `safeguards-data/inventory` by `anthropic-safeguards-slab` and `anthropic-safeguards-media`. The allowing statement is `S3DeliversInventoryReports`.